To save storage, Tomás wants his Model Context Protocol (MCP) data-import tool to discard a running job whenever it needs to ask the user something. The client would then resend the original tool call with the answer. His tool has already handed the client a task.

Multi Round-Trip Requests (MCP proposal SEP-2322, Final, created 2026-02-03) rules this plan out. A tool may move from the ephemeral workflow, which keeps no server state, to the persistent workflow, which uses Tasks, but there is no path back. Returning a task commits the tool to storing server-side state for the task's duration, and every later interaction must use the Tasks API.

For a mid-job question, Tomás sets the status to `input_required`, returns `inputRequests` from `tasks/result` and receives the answer through `tasks/input_response`. Any later protocol changes are in the current MCP specification, not the finalized proposal.